Picking out documents in the Claude Office add-in's `access_policies` means pairing one kind of value with a single operator. A suffix match (`endsWith`) is possible only on a label's name, `mip_label_name`. A location can be matched whole or by prefix, using `equals` or `startsWith` on `file_path`. A label's GUID can be matched case-insensitively with `equals` or tested for presence with `exists`, the only two options on `mip_label_guid`; `true` stands for any label and `false` for unlabeled. Each such type-and-operator pair is called an identifier.

```json
{ "type": "file_path", "startsWith": "//fileserver/restricted/" }
```